**The 1,000-entry limit and oversized Claude Tag repository lists**

The 1,000-entry limit in the Claude Tag API applies to a Bundle repository list that you add to, so a longer list can still exist when the Bundle was filled in claude.ai. Through the API you can read that list, send it back and remove entries from it. Adding an entry works only if the same request brings the list down to 1,000. The API is in beta and available only to Claude Enterprise organizations.